**Listing deals that have stopped moving**

A sales team can get a list of the opportunities stuck at one stage, each with the time it has spent there, posted in a Slack thread. The list comes from Claude Tag when the channel has a Go-to-market connection such as Salesforce, HubSpot or Gong. The message names the stage and asks for the duration, as in this example for stage 3:

```text
@Claude which deals are stuck in stage 3, and how long has each been there?
```